**Q: I've got a dozen subagent files plus teammates and workflows, and I'd love to put the whole lot on Haiku without editing each one. Possible?**

Two environment variables do it in Claude Code v2.1.257 or later. Put the model in `CLAUDE_CODE_SUBAGENT_MODEL` and set `CLAUDE_CODE_SUBAGENT_MODEL_FORCE` to `1`. Together they apply one model to every subagent, teammate, and workflow agent. Add them to the `env` block of a settings file:

```json
{
  "env": {
    "CLAUDE_CODE_SUBAGENT_MODEL": "haiku",
    "CLAUDE_CODE_SUBAGENT_MODEL_FORCE": "1"
  }
}
```

To confirm, run `/tasks` while a subagent is working and read the model on its row. Expect two exceptions that stay on their parent conversation's model: a fork, and a skill that runs in a subagent with `model: inherit`.